Knitters ask a pattern helper about a cable stitch, work a few rows, then come back with another question. To estimate how often the full history will need resending, the developer wants to know how long the server-held chat survives a pause.

For message threads, a Messages API beta (header `message-threads-2026-08-12`), plan on 5 minutes. The count starts at the last response that the API stored, not at the start of the conversation. It is a planning figure and not a promise: threads are best-effort, and one might end within those 5 minutes. A knitter who replies after two minutes will probably be inside the window, yet the continue request might still return a 404 with `thread_not_found`. In that case the helper replays by sending the full conversation, `system` and `tools` in a new create request.